**New to this API, so maybe a basic question. Someone attached a PDF to a message in a project. If I delete that attachment with the Compliance API, is the PDF they uploaded deleted?**

It might not be. In the new projects experience, attaching a file to a message in a project gives the project its own copy of that file. That makes two things to think about: the file that the user uploaded and the copy that the project holds. With the Claude Enterprise Compliance API, you can remove the project's copy with Delete file, or remove the whole project with Delete project. Either delete can leave the user's original upload behind, so don't count the PDF as erased on the strength of that call alone.